Within roughly 2 minutes, a host rehearsing the participant experience should get to `▸ ready` and find their Minecraft bot listed under "Connected bots" in the web admin panel. The rehearsal consists of working through `README.md` steps 1-4 on the host's own laptop, and the laptop should be off any corporate VPN while doing so. HOST.md, the presenter runbook for Anthropic's Agent Battle workshop on Claude Managed Agents, lists this dry run among the tasks to finish before the event.